A faulty rubric or faulty ground truth (the expected value for a case) is a measurement error, yet during `/claude-api hillclimb` it sends every round chasing a harness fix for the Claude-powered app's eval. The repair comes before round 1 and has two parts. Correct the rubric or the expected value, then re-run only the judge on the stored baseline transcripts. The model does not need to be run again.